Tenants of an apartment-management portal sometimes get an error screen after Claude declines a question and the portal asks a second model. The logs show a 400 on the second call, caused by a rejected discount token.

That token is the fallback credit token (beta, Messages API, header `fallback-credit-2026-07-01`), which a refusal returns to make a retry on another model cheaper. The `fallback_credit_token` parameter accepts it in two shapes, shown here as Python arguments:

```python
# Plain string: a failed token returns a 400 error (default)
fallback_credit_token=token

# Object: a failed token still yields an answer
fallback_credit_token={"token": token, "mode": "best_effort"}
```

The portal was sending the bare string, so a failing token produced the error in place of a reply. With the object and `"mode": "best_effort"`, the retry is served even when the token fails, and it is billed at the normal price, without the discount.